To give members of a Claude Team or Enterprise organization an in-house address for access, seat, and feature questions, a Primary Owner or Owner types an email address into the Email field, may put a person or team name into Name (optional), and finishes by clicking "Save changes." Because Claude sends no confirmation message, verifying the address first matters. Both fields sit in the Internal help contact section.